A podcast producer's developer has a show-notes agent and a script that dumps everything the agent emits. He wants to see only the agent's words and have the script finish when the agent stops.

A Claude Managed Agents (beta) session labels each event with a type, so a shell loop built on Anthropic's `ant` CLI (2.14.1 or later, plus `jq`) can branch on it. He opens the stream before sending his message, then reads:

```sh
exec {stream}< <(ant beta:sessions:events stream --session-id "$SID" \
  --transform '{type,text:content.#(type=="text").text,err:error.message}' --format jsonl)
# pause, then send the message here
while IFS= read -r -u "$stream" event; do
  case $(jq -r .type <<<"$event") in
    session.status_idle|session.status_terminated) break ;;
    agent.message) jq -r '.text // empty' <<<"$event" ;;
  esac
done
```

The loop breaks on `session.status_idle` or `session.status_terminated`. For `agent.message` events it prints the text, and `// empty` prints nothing when the text is absent.